A QA engineer at a freight company has to review chat logs from a dispatch assistant that calls the company's own functions. Before she can flag broken conversations, she needs to know what a healthy one looks like from start to finish.

The assistant relies on tool use with Claude on Amazon Bedrock, in which Claude asks the server to run a function and then uses its output. A complete conversation flows in this order:

1. The user question, such as "What time is it?"
2. The assistant tool request, a message from Claude holding a text part and a `toolUse` part.
3. The tool results, which the server sends in a user message.
4. The final assistant response from Claude.

She can check each log against that sequence. The first three messages, user then assistant then user, form the history that the server sends to Claude to obtain the fourth.